A team making a tool that drafts grant proposals wants its agent to get guidance from a second model while it works. One engineer has started sketching a config with a name, a description and a prompt for that second model, and he can't tell where it belongs.

In Claude Managed Agents (beta), a model that the session's primary thread consults mid-turn is called an advisor, and its configuration is much smaller than his sketch. It is the `advisor` member of the agent's `multiagent` block and takes exactly two fields, `type` and `model`, in the form `{"type": "enabled", "model": "<model id>"}`. The name, description and prompt have no place in it. With the Python SDK, this value goes in the `multiagent` argument of `client.beta.agents.create`:

```python
multiagent={
    "type": "multiagent_20261001",
    "advisor": {"type": "enabled", "model": "claude-opus-5-6"},
}
```